**Q: Which AWS account ID should I expect in CloudTrail when Anthropic reaches my Enterprise Frontier Safeguards bucket on Claude Platform on AWS?**

Expect the Anthropic AWS account that your setup file named. Setup files from the Claude Console name account `804820989669`.

To verify, open AWS CloudTrail in `us-east-2` and go to **Event history**. Use that region even when the S3 bucket itself is located somewhere else. Then go through the `AssumeRole` calls into the IAM roles that your setup created: each one should originate from the account in your setup file. If a call comes from any other caller, report it to your Anthropic account team. Enterprise Frontier Safeguards is currently in beta.